Zero failures, says the health monitor of a parking-permit service, while residents complain about unanswered questions and the nightly bulk job leaves renewal letters unwritten. The monitor counts only exceptions and failed HTTP statuses, and the Claude API doesn't report a refusal, meaning a declined request, as either.

A refused request comes back as a 200 response. In a batch, a refused request has the result type `succeeded`. Both look healthy to code that watches only for errors.

The signal in both places is `stop_reason`. For live chat, the service checks whether `stop_reason` is `refusal` on each response. For the nightly job, it makes the same check on every `succeeded` result. Counting those matches gives the monitor a refusal figure separate from its error figure.